**Q: Which date and time tools does Claude get in the Claude Academy agents example, and what does each one do?**

The example, from the lesson on agents and tools in the Claude API course, gives Claude three datetime tools:

- `get_current_datetime` gets the current date and time.
- `add_duration_to_datetime` adds time to a given date.
- `set_reminder` creates a reminder for a specific time.

They illustrate how an agent works: Claude receives a goal and a set of tools, and you rely on it to combine them. A dated reminder maps to `set_reminder`, a question about a 1000th birthday maps to `add_duration_to_datetime`, and a harder request can chain several of the tools together.